Freshly compacted history might look like a clean slate for swapping tool definitions or rewriting instructions. Anthropic's test on Claude Fable 5.2 and Claude Opus 5.5 showed otherwise. When a request changed `tools` or the system prompt and also returned earlier thinking blocks, the Claude API answered with a 400 error, even on the first request following a compaction triggered at a token threshold. The rejection comes from the prefix check, which some Claude models run.